Last week Kwame, a data analyst, set up Claude Desktop on his own laptop to use a third-party inference provider. Now he wants to change one value and has forgotten how he reached those settings.

Because Claude Desktop is running on a configuration that he applied, he can reopen the in-app configuration window from the account menu. He opens that menu at the bottom of the sidebar and clicks **Setup**.

His teammate Lena looks in the same menu on her company-issued machine and finds no **Setup** entry. That is expected in two cases: the account menu leaves out **Setup** when a managed profile supplies the configuration, and also when a bootstrap server supplies it. In every other case, the menu lists the item.